**Confirming that a plugin reached people**

After rolling out a Claude plugin to her support agents, Nomvula has been asking them one by one whether it arrived.

The Compliance API logs `claude_plugin_downloaded` when the archive of the plugin version a member was served is downloaded to install or update the plugin. It covers Claude in the browser, the Claude desktop app, Claude Code and cloud sessions. There are two triggers:

- `user_action`: the member explicitly installs, updates or downloads the plugin.
- `first_delivery`: a fetch creates the member's install record, through either a background sync of a plugin distributed to them or their own first install.

A member's own first install carries both records, which matters when counting. Re-syncs are not recorded, nor is the later background delivery of a plugin the member enabled in Claude.

```http
GET /v1/compliance/activities?activity_types[]=claude_plugin_downloaded
```